**Save plugin** or **Update**, selected on a rewritten `SKILL.md` file in Chat, applies a new version of your own skill in Claude Desktop for Claude for Government. First describe the change and ask Claude to read the skill's `SKILL.md` instructions, write the whole updated skill to a new file named `SKILL.md`, keep the skill's name, and show you the file. Read it, select the option and confirm. You can't undo the update. Windows needs Claude Desktop 4.16336.0 or later, and versions before 19.39161.0 show **Save skill** instead of **Save plugin**.